**Our CRM's MCP server has a maintenance window tonight. Must we stop users from opening agent sessions until it's over?**

Only if you want to. In Claude Managed Agents (beta), a session starts even when an MCP (Model Context Protocol) server is unreachable or rejects the credential, and users can keep interacting with it. You get a `session.error` event naming the server, and the response is yours to choose:

- block further interaction,
- trigger a credential rotation, or
- let the session go on without that server's tools.

For a maintenance window, the third option fits if the agent is still useful without CRM access. The connection is retried the next time the session moves from `session.status_idle` to `session.status_running`, so a session gets another attempt after the server returns.